A user on an Enterprise account who needs more spend can ask for an increase from inside Claude, with no need to go elsewhere. In-app notifications arrive for that user at two points, first at 75% and then at 95%. Both the notifications and the request option are the user-facing side of spend alerts in Claude Enterprise.